**Two organizations, one identical label**

An agency runs a trivia game for one client and a large subtitle service for another, each in its own Google Cloud project. Filling in a capacity overview, the developer copies the label from each Rate limits page in the Claude Console and gets the same words twice, although the workloads differ greatly in size.

The label can't answer the question. On Claude Models on Google Cloud (Anthropic managed), the badge at `platform.claude.com/spending/rate-limits` says **Custom tier** for every organization, regardless of its actual usage tier. Matching badges therefore don't mean matching tiers.

The overview is better built from numbers. The Rate limits page and the Rate Limits API give each organization's rate limits, and `platform.claude.com/spending/spend-limits` shows the monthly spend cap of its tier, if the tier has one.